**New versions of published skills and plugins**

A new version of a published skill or plugin in a Claude Team or Enterprise organization takes effect when it is approved. At that point, everyone who uses the item gets the update automatically. While the new version is still waiting for a decision, users stay on the currently approved version of the item in the organization library.